Telling "nothing diverged" apart from "not finished yet" takes two separate `None` checks in the Anthropic Python SDK. On a Claude API turn that used cache diagnostics and referenced a previous response, the outer value being `None` signals no detected divergence, while an inner `None` signals a comparison that is still pending and should be treated as inconclusive. With `r2` as that turn's response:

```python
result = r2.diagnostics
if result is None:
    print("Requests did not diverge.")
elif result.cache_miss_reason is None:
    print("Still pending; check the next turn.")
else:
    print(result.cache_miss_reason.type)
```

Only the last branch has a reason to read, found at `r2.diagnostics.cache_miss_reason.type`.